**One status label for SDK middleware in our feature inventory?**

*I'm filling in a spreadsheet and need one cell: is Anthropic SDK middleware "Available" or "Beta"?*

Use two rows, because the status of middleware (the SDK hook that runs your code around requests and responses) depends on the API.

For the Messages API, it is Available with all models on every supported platform: the Claude API, Claude Platform on AWS, Amazon Bedrock, Amazon Bedrock (bedrock-runtime), Claude Models on Google Cloud (both Anthropic managed and Google managed), and Microsoft Foundry.

For Managed Agents, it is in Beta with all models, on the Claude API, Claude Platform on AWS, and Claude Models on Google Cloud (Anthropic managed). There it runs only on your SDK client's calls to the Managed Agents API, not on the model calls inside the agent's loop.